**Why an archived tunnel is missing from the list**

An MCP tunnel that has been archived does not show up in a plain List Tunnels request to the Anthropic Admin API, because archived tunnels are filtered out unless the caller asks for them. The request below brings them back into the results:

```
GET /v1/organizations/tunnels?include_archived=true
```

The switch is the optional boolean `include_archived`, which is `false` when left unset. New integrations should build on the Claude API's `/v1/tunnels`, since this beta Admin API endpoint is deprecated and due for removal once the migration window is over.